A founder weighing whether to build her company on Claude wants to hear how other startup leaders work with Anthropic day to day, in their own words. Anthropic's "Problem Solvers" page, at claude.com/problem-solvers, offers that: it presents unscripted conversations between founders building on Claude and the Anthropic engineers deeply embedded in their work.

Leaders of six companies are featured. They are Michael Truell of Cursor, Max Junestrand of Legora, Anton Osika of Lovable and Scott Wu of Cognition, each a co-founder and CEO; Michele Catasta, President & Head of AI at Replit; and Kay Zhu, co-founder and CTO of Genspark. Each profile pairs a short account of the company with a quotation from its leader. Anthropic's framing is that founders keep building on Claude because of a partnership that scales with their ambitions.